**Q: `mcp-publisher publish` fails with "Registry validation failed for package". I assumed it was a login problem and signed in again, but nothing changed. What am I missing?**

That MCP Registry error points to your package, so logging in again is not the fix. Make sure the package includes its ownership-verification marker, which is a piece of metadata inside the package that names your MCP server.

The required marker depends on the package type. An npm package needs an `mcpName` property in `package.json`. A PyPI or NuGet package needs an `mcp-name: <server-name>` line, or an HTML comment with it, in the package README. Other types, such as OCI and MCPB, have their own verification mechanism, so check the one for your type. The MCP Registry is currently in preview.